`capabilities.effort` is the entry on a Claude Models API model object that covers the effort feature. It reports at two depths. `capabilities.effort.supported` says whether the model supports effort overall, and each effort level has its own flag: `capabilities.effort.max.supported` shows whether effort `max` is available, with matching entries for `low`, `medium` and `high`. With the Anthropic Python SDK, the lookup follows a check that `capabilities` is present:

```python
m = client.models.retrieve("claude-opus-4-8")
if caps := m.capabilities:
    caps.effort.supported       # effort overall
    caps.effort.max.supported   # effort: max
```